Sofia, a technical writer, has a cluttered list of old Claude conversations in VS Code. One has an unhelpful title, several are finished, and last week she tucked away one that she now needs again.

Each conversation in the Claude Code VS Code extension is saved as a session, and all three jobs happen in the sessions list, which opens from the Claude icon in the Activity Bar. To fix the title, she hovers over the session and clicks the rename icon. To put a finished one away, she hovers over it and clicks the archive icon.

Bringing one back takes a few more steps. She first turns off any filters, since archived sessions are hidden while a filter is on. Then she expands **Archived sessions**, hovers over the session, and clicks **Unarchive session**.